"View effective role" is an option on Claude Enterprise plans that shows the combined result of custom roles for a member or group. It lists every capability, admin permission and connector, together with the role that grants each one. To open it, go to Organization settings > Members or Organization settings > Groups, find the member or group, open the "⋮" menu on the right side of the row, and select the option. For members, it appears only when their role is "Custom" and at least one custom role is assigned through a group.